The reliable knowledge cutoff of a Claude model is the date through which its knowledge is most extensive and reliable. For Claude Sonnet 4.6 (`claude-sonnet-4-6`), that date is August 2025. Anthropic lists a second, later date for the model as well: the training data cutoff of Claude Sonnet 4.6 is January 2026, five months after its reliable knowledge cutoff.